**Testing whether a customization broke Claude Code**

When Claude Code's configuration misbehaves, or the session hits automatic model fallback and you suspect one of your own customizations, start it with those customizations disabled and compare. The flag for this is `--safe-mode`, run as `claude --safe-mode`, and it sets `CLAUDE_CODE_SAFE_MODE`. Sign-in, model choice, permissions, and the built-in tools continue to function as usual, and that is the difference from `--bare`. Keep one limit in mind when you read the result: part of the managed configuration remains active during a safe-mode session.